**Q: I'm new to this. I want only two of our workspaces to send spans to a certain collector. Which workspace option on a Claude API telemetry destination does that?**

Use `"include"`. A telemetry destination in the Claude API (beta) is an OpenTelemetry endpoint registered for your organization, and its `workspaces` setting decides whose spans it gets. When `workspaces.type` is `"include"`, the destination covers the workspaces on its list and no others. Put your two workspaces on the list, and every other workspace stays uncovered by this destination, including any new workspace that isn't on the list.

The alternatives work the other way around: `"all"` covers every workspace, and `"exclude"` covers every workspace except the listed ones.